Before pointing a workload that depends on zero data retention (ZDR) at Claude Opus 5.6 on Claude Models on Google Cloud (Anthropic managed), confirm that your organization is eligible. Ask the Anthropic account representative, since this model requires 30 days of retention for organizations that don't qualify. If the answer is no, run that workload on a model free of the requirement, or consider the other ways that exist to use such a model. Models that carry this retention requirement are known as Covered Models.